**My app's message stream has banners whose lines start with `PostToolUse:Bash says:`. I never wrote that prefix. Where is it coming from?**

That prefix identifies the hook that produced the text. On Claude Code v2.1.227 or later, a hook's `systemMessage` can reach a TypeScript Agent SDK application as an `SDKInformationalMessage`, the generic text banner with `type: "system"` and `subtype: "informational"`. When it arrives that way, every line begins with the hook's name, and `PostToolUse:Bash says:` is one example.

This delivery is possible rather than guaranteed for all hooks, since how output surfaces is defined per hook event. Handle the banner like any other informational message by rendering `content` as plaintext at the given `level`.